`anthropic[bedrock]<2` for Python and `anthropic-ai/sdk:<1.0` for PHP are capped requirements for the Anthropic SDK. Each installs the last major version before API version `2026-10-21`, which Claude models numbered 4.6 or lower do not support on Amazon Bedrock. The Composer command adds the AWS SDK for PHP, `aws/aws-sdk-php`, in the same step.

```bash
pip install -U "anthropic[bedrock]<2"
```

```bash
composer require "anthropic-ai/sdk:<1.0" aws/aws-sdk-php
```